**An edited history that passes once may fail later**

A request that rewrites earlier turns and replays stale `thinking` blocks can succeed on one call and get a 400 on another. That uncertainty applies to Claude Haiku 5.5, Claude Sonnet 5.5, Claude Opus 5.5 and Claude Fable 5.1 when the request has not opted in to the preserved-thinking check, and no single outcome predicts the next. Developers can keep history append-only, leaving sent content unchanged, or opt in by setting `prefix_mismatch_behavior`. Code that does neither must cope with both the error and its absence.